Priya builds small gadgets on weekends and runs long coding sessions with Claude on her Windows laptop. She wonders whether a little screen beside her keyboard could show her when Claude is asking for permission, so she doesn't have to keep the window in view.

It can. Claude for macOS and Windows can connect Claude Cowork and Claude Code to maker devices over BLE (Bluetooth Low Energy), so developers and makers can build hardware that displays permission prompts, recent messages and other interactions. Anthropic describes this in its GitHub repository anthropics/claude-desktop-buddy.

There are conditions. The BLE API is available only when the desktop apps are in developer mode, which Priya turns on under **Help → Troubleshooting → Enable Developer Mode**. It is intended for makers and developers, and it isn't an officially supported product feature.